**Organization instructions in Claude Team and Enterprise plans**

Organization instructions are custom instructions that an owner of a Claude Team or Enterprise plan writes once and that Claude then follows for everyone in the organization. They reach three products: chat, Claude Cowork, and Claude Code. They do not apply in Claude for Excel, Claude for PowerPoint, Claude for Word, or Claude for Outlook.

The feature is meant for four kinds of content: communication standards, formatting requirements, compliance guidance, and domain-specific context. It works best for behavior that should be uniform across every conversation, such as a required tone, a standard way of formatting responses, or background that holds for the whole organization.

Access is limited by role. Owners and Primary Owners on Team and Enterprise plans have the feature, and Owner is the minimum role needed to configure it. Nobody below the Owner role can view or edit the text, even though it affects their conversations.

Organization instructions are one of two levels of instructions that Claude supports. The other level is individual user instructions, which each person sets for themselves. The two differ on three points:

- **Author.** Owners and Primary Owners write organization instructions, while each user writes their own individual instructions.
- **Scope.** Organization instructions cover all people in the organization in chat, Claude Cowork, and Claude Code. Individual instructions cover only that person's conversations.
- **Visibility.** Only Owners and above can see or change organization instructions. Only the user who wrote individual instructions can see or change them.